**New here. Where is the switch for activity recording, and does it matter when I flip it?**

*I just finished setting up Claude Models on Google Cloud (Anthropic managed).*

The switch you want is the **Compliance API** toggle. Open the Claude Console, go to the Compliance page at `platform.claude.com/data-controls/compliance`, and use the toggle there. It changes the setting for the Anthropic organization that setup created for your Google Cloud project.

Timing does matter. The Compliance API records no activity events for as long as it is off, and those missed events can't be recovered afterward. Turning it on later won't fill in the gap, so enable it before any period whose activity you want recorded.